A project manager has signed off on the design of her plugin and is curious what Claude will make first and when the documentation gets written.

Phase 4, Implementation, of the create-cowork-plugin skill in Anthropic's knowledge-work-plugins repository sets a four-step order, with the goal of creating all plugin files according to best practices. Claude starts by creating the plugin directory structure. Next it creates the manifest, `plugin.json`, which sits at `.claude-plugin/plugin.json` and needs at least a `name`. Third, it creates each component, consulting `references/component-schemas.md` for the exact formats. The last step is a `README.md` that documents the plugin.